**Agentic loop versus single-turn tool use: two differences (Claude API)**

Agentic loop code differs from a single-turn Claude tool-use program, which makes one tool call and returns one result, in two respects. First, a `while` loop keeps running tools and feeding results back as long as the response's `stop_reason` equals `"tool_use"`. Second, the `messages` array is no longer rebuilt for each request; it becomes a running list that the program appends to. In Python the first difference shows up as this line:

```python
while response.stop_reason == "tool_use":
```